On Monday morning, a translation pipeline that worked on Friday can no longer get Claude API tokens. Aisha, the on-call engineer, needs to know whether someone switched its access off, and who.

The pipeline's `FederationRule` object, the rule binding its external OIDC identity to Anthropic, answers both questions. If `archived_at` is set to a date-time, the rule is archived and rejects token exchange. Three fields record the actors involved: `created_by_actor_id` for whoever created the rule, `updated_by_actor_id` for the last one to update it, and `archived_by_actor_id` for the one who archived it. Each holds a tagged ID starting with `user_` or `svac_`, and each can be null.

Aisha finds a Saturday timestamp in `archived_at` and a `svac_` ID in `archived_by_actor_id`, which tells her when the rule was archived and which actor did it.